**Needing a finished thing, not a paragraph of advice**

Aiko teaches high school chemistry. For next week's unit she wants a diagram of a reaction pathway, a small interactive tool her students can try, and a slide deck for parents' night. She is unsure whether Claude can produce any of these or only describe them.

What she wants are artifacts, the outputs you create with Claude, Anthropic's AI assistant. Artifacts include designs, decks, living documents, code, diagrams, and interactive tools. Aiko can describe each item in conversation and build it with Claude, refining it as she goes.

Her plan matters for part of the list. Designs, decks, and living documents are on paid plans, so the parents' night deck requires a paid plan. The diagram and the interactive tool are not among those three paid-plan types.